For a conference-planning product, a multiagent session in Claude Managed Agents hands venues, catering and travel to separate child threads. The developer subscribed to each child thread's stream to drive a running total on the organizer's screen, and the total never updates.

Those streams are the wrong place to listen, since child threads' own streams do not carry the `session.usage` event, the snapshot of a session's cumulative usage. The totals are available in these places:

- the session stream, `GET /v1/sessions/{id}/events/stream`, which delivers `session.usage`;
- the events list, `GET /v1/sessions/{id}/events`, where the same event appears;
- the `usage` field on the session object, which holds the same totals.

A screen that is already streaming can switch to the session stream. A page that loads later can read `usage` from the session object.